**`claude-swarm` and leftover tmux teammates**

`claude-swarm` is the name of the tmux session that holds teammate panes when the lead of a Claude Code agent team (experimental) was started outside tmux. That session lives on a separate tmux server, which you reach with tmux's `-L` flag. A lead started inside tmux is a different case: its teammate panes are in your own tmux window, and you close them there. The distinction decides how you stop teammates that are still running after the lead's session ends.